A deputy general counsel is about to approve switching on automated legal agents and asks how their output will be labeled and what to check first.

The managed-agent cookbooks in Anthropic's anthropics/claude-for-legal repository state that everything their agents produce is attorney work product in a normal deployment. Each manifest has a headless append, text added to the agent's system prompt, that instructs the agent to prepend the work-product header from the user's plugin configuration. The cookbooks give two instructions before launch. First, confirm the header with the legal team before deploying. Second, if the deployment processes material that should not be retained, review Anthropic's data retention settings and the organization's own storage retention before turning the agents on. She can have her team read the configured header and decide whether the second check applies.